Measurement effort in a Claude API audit belongs where the loss repeats. On Claude Mythos 5.1 and other models with preserved thinking, editing earlier history invalidates the `thinking` blocks that follow the edit. Some of those edits disappear for good after a single repair, while others come back in each conversation that runs into them. The repeating group is Tier 3 (recurring) plus Tier 4 (stop), and it calls for numbers before a decision. The single-repair group is Tier 0 (fine), Tier 1 (accidental) and Tier 2 (fixable).